"We have it, or we connect it, or we fall back" is a line in the connector neutrality rule (`shared/connector-neutrality.md`) of Anthropic's small-business plugin. It fixes the order in which the options for an owner's tool are presented. The plugin is to state them in that order, say them once, and give the trade-off in one line. The rule also bans one move outright: "Never pitch a competing tool because ours is missing."